**Q: Odd one. A long conversation on Claude Opus 5.6 was fine, a teammate deployed a new tool to our MCP server, and the next turn came back 400. I never touched the message history. How are these related?**

You didn't edit the history, but the API treats the deploy as if you had. With the Claude API's MCP connector (beta), a change to a server's tools counts as a history edit on Claude Opus 5.6, Claude Sonnet 5.6, Claude Fable 5.2 and Claude Mythos 5.2, so the next request in a multi-turn conversation can return a 400.

Multi-turn code should therefore pin the tool list. On the Claude API and Claude Models on Google Cloud (Anthropic managed), that means sending beta `mcp-client-2026-09-15` on every request and passing each assistant message back unchanged.